A café owner keeps her books in Xero and records one wholesaler bill with several entries, some for stock and some for equipment. She asks how a check for double entries can avoid mistaking those parts of one bill for repeats. The gotchas reference of the month-end-prep skill, in Anthropic's small-business plugin, answers for Xero specifically: a split transaction is one document whose `line_item_cardinality` is above 1.

The rule that follows is "compare documents, never lines." A split is a single purchase divided across multiple general ledger categories, and splits of the same transaction are never duplicates. Her wholesaler bill therefore counts once, however many lines it holds, and it is compared only with other documents. The QuickBooks equivalent in the same reference is to group rows by `TxnID` and compare only transactions with distinct IDs.